**Asking Zoom for only the data an integration needs**

A developer who wants to read and change Zoom data through a single endpoint, choosing precisely which data comes back, has an alternative to Zoom's fixed REST endpoints: the Zoom GraphQL API, which is in beta. Documentation of it ships with the Zoom plugin, which is partner-built and published in the knowledge-work-plugins repository that Anthropic hosts on GitHub. The file sits among the references of the plugin's rest-api skill, at `partner-built/zoom-plugin/skills/rest-api/references/graphql.md`, under the title "Zoom GraphQL API (Beta)".